**Hi, hoping to show a person's name beside each attestation we pull from the Compliance API's Security posture endpoint. What does that take?**

It takes the right scopes and a second lookup. The `attested_by` object, which identifies the person who attested, is filled only for a key with `read:org_audit`, or with `read:compliance_org_data` and `read:compliance_user_data` together.

Even then it identifies the person only by `user_id`, with no name or email address. Call List organization users to get those, keeping in mind that it covers current members of the organization. The same `user_id` appears on the `actor` of the attestation activity, so you can also use it to match an attestation with that activity.